An assertion keeps failing in Lucía's integration test. She asked for two Python libraries, then compared what she sent with what came back, and the reply holds five extra lists and a type label.

Her test targets the Claude API's beta Create Environment endpoint, `POST /v1/environments`. In Anthropic's example for a cloud environment, the request specifies only `"packages": {"pip": ["pandas", "numpy"]}`. The `config.packages` object in the response lists all six package managers, with empty arrays for those the request did not mention:

```json
{
  "apt": [],
  "cargo": [],
  "gem": [],
  "go": [],
  "npm": [],
  "pip": ["pandas", "numpy"],
  "type": "packages"
}
```

The lists cover Ubuntu/Debian (`apt`), Rust (`cargo`), Ruby (`gem`), Go (`go`), Node.js (`npm`) and Python (`pip`) packages, and `type` defaults to `"packages"`. Lucía changes the test to check the `pip` array and expect the other five to be empty.